Any go-to-market (GTM) task or question, whether it concerns marketing, sales, product, or customer-facing work, falls within the intended use of one skill in the GetWhys plugin for Claude, according to that skill's description. Its job is to base such work on real buyer interviews, personas, brand voice, and messaging frameworks from GetWhys. The skill is named `validate-gtm-output`.